# Turning off up-front thinking on Claude Sonnet 5.5

Claude Sonnet 5.5 on the Claude API has a thinking type named `between_tools`, which removes the thinking the model would otherwise do before it starts a reply. No setting on this model produces less thinking. An integration that runs with thinking switched off today should move to it:

```json
{
  "thinking": {"type": "between_tools"}
}
```

The setting is tied to effort, the main control over how much the model thinks. Claude Sonnet 5.5 accepts `between_tools` at `high` effort and at the levels beneath it. Pairing it with `xhigh` or `max` produces a 400 error, so those two levels always leave up-front thinking available.

A second restriction applies over the life of a conversation. Per-message effort, a beta feature, normally lets an application raise or lower the level partway through. Under `between_tools` the level is fixed: if a message carries an `output_config.effort` value different from the one currently in force, the API answers with a 400 error. An application that wants a different effort on different turns needs adaptive thinking.

Prompts need a cleanup during the migration as well. A system prompt may still hold a sentence ordering the model not to think. Delete it when adopting `between_tools`. On Claude Sonnet 5.5, instructions of that kind raise the chance that internal XML tags show up in the output that users see, and the request parameter already does the job of removing up-front thinking.